**`auth:` alternatives on a Claude apps gateway `bedrock` upstream**

The `auth:` block of an Amazon Bedrock upstream in `gateway.yaml` can hold explicit credentials in place of the preferred `auth: {}`:

```yaml
auth:
  aws_access_key_id: ${AWS_AKID}
  aws_secret_access_key: ${AWS_SK}
  aws_session_token: ${AWS_ST}
```

It can hold a Bedrock API bearer token instead:

```yaml
auth:
  aws_bearer_token: ${AWS_BEARER_TOKEN}
```

Each `${VAR}` resolves to an environment variable at boot. The `AWS_ACCESS_KEY_ID`, `AWS_SECRET_ACCESS_KEY`, and `AWS_SESSION_TOKEN` env vars also supply credentials. For production, the gateway pod should get an IAM role rather than static keys embedded in a container image.